**The local Cowork project I made from a folder isn't in my projects list as a local project anymore. Where did it go?**

Claude Desktop probably moved it into your Claude account. It does this automatically for projects created from a folder on your computer. Each project keeps its name, so look for it under the same one. After the move, the original local project no longer appears in your projects list.

Timing depends on your plan. On Pro, Max, and Ultra plans, the move happens in Claude Desktop. On Team and Enterprise plans, it happens once Chat and Cowork unified is on for you. The project's folders and files stay on your computer, and nothing is uploaded or deleted.